The MRPeasy plugin is a listing in the Claude plugin marketplace that links Claude to a user's account in MRPeasy, a manufacturing ERP (enterprise resource planning) system. The link runs through MRPeasy's own MCP (Model Context Protocol) server. Access is read-only, so the plugin retrieves data from the account and does not change it.